A cautious office administrator likes to see each step before software does it, and he wants to know who is saying yes when the browser assistant stops asking him. As of August 26, 2026, Claude in Chrome automatically approves actions it determines to be safe, using the same mechanism as auto mode in Claude Code. A classifier reviews each action Claude is about to take, such as navigating to a new website or entering text into a page, and compares it with what the user originally asked for. An action that does not match the request is blocked. If the administrator would rather keep approving Claude's actions manually, he can switch automatic approval off in his settings.